# Troubleshooting: inconsistent or unexplainable moderation verdicts from Claude

**Symptoms**

- The same listing or comment is approved on one run and rejected on another.
- A rejection can be justified only by the paragraph the model happened to write.
- A policy update was made by editing the prompt, and nobody can review what changed.

**Cause**

The system pastes the policy into a prompt and asks Claude for the verdict directly. That build works in a demo, and these three problems are what it produces at production volume.

**Target behavior**

Production moderation needs the same decision whenever the inputs are the same. It needs an evidence trail that names the rule, the assertion (an individual check within the rule), and the expected and actual values. It also needs rules stored as versioned artifacts that can be diffed and replayed.

**Fix**

Restructure the system along the lines of the Claude Cookbook guide "Content policy enforcement with Claude".

1. Write a schema of typed fields that describes what can be known about a piece of content.
2. Have Claude compile the policy into JSON rules over those fields, so that the policy exists as an artifact instead of prompt text.
3. Replace the verdict request with an extraction request. The extractor makes one Claude call for each piece of content and, using structured outputs, reads its text and image into the typed fields.
4. Move the decision to a rule engine that has no model in it. The engine applies the compiled rules to the extracted fields, returns the same verdict for the same inputs, and records an audit trail for every assertion.

After the change, a disputed rejection is answered from the trail: which rule, which assertion, what was expected and what was found.